**What's step one for Admin API access from an individual Claude Console account?**

Set up an organization. Open the Organization settings page in the Claude Console, at `platform.claude.com/settings/organization`, and do it there. This has to happen first because an individual Console account can't create an Admin API key, and the Admin API is used with a Claude Console organization.

The requirement also covers usage and cost reporting. The endpoints of the legacy Usage and Cost API (`/v1/organizations/usage_report/messages` and `/v1/organizations/cost_report`) are part of the Admin API and require Admin API credentials, so an individual account that wants those reports begins with the same setup step.